Claude Fable 5 (`claude-fable-5`) did not reach every type of customer in the same way when Anthropic announced it. At announcement, the model was fully available on the Claude API and on consumption-based Enterprise plans. Subscription plans were to get Claude Fable 5 in stages, and Anthropic said that the schedule for those stages could be found in its announcement.